A data manager sees one site call a side effect "bad" and another call it "troublesome," and she needs a common scale for how intense an event was. The clinical-trial-protocol skill in Anthropic's life-sciences repository grades adverse event severity with CTCAE v5.0, the Common Terminology Criteria for Adverse Events. Grade 1 (Mild) is asymptomatic or mild, with no intervention. Grade 2 (Moderate) means minimal intervention is indicated and instrumental activities of daily living (ADL) are limited. Grade 3 (Severe) is medically significant, involves hospitalization or is disabling, and limits self-care ADL. Grade 4 (Life-threatening) means urgent intervention is indicated. Grade 5 is death related to the adverse event. For Grades 1 through 4, the skill asks for 2-3 examples each in the protocol's subsection 8.3.3.1.